Prompt cache reads are billed as a percentage of a Claude model's base input price, and the percentage differs by model. Claude Fable 5.2 and Claude Fable 5.1 charge 2.5%. Claude Opus 5.6, Claude Opus 5.5, Claude Sonnet 5.6 and Claude Sonnet 5.5 charge 5%. Other models charge 10%. On Claude Opus 5.6, with a $4 base input price, 5% works out to $0.20 per million tokens.